**Q: Can I just paste our ERP login into the chat so Claude for Manufacturing hooks everything up for me?**

No, on both counts. The plugin's `onboarding` skill tells Claude never to take a credential in conversation and never to connect anything on the user's behalf. Credentials go into connector settings instead. Some connectors need an admin action that a plant person cannot perform, and the skill covers that case too: Claude is to say exactly what to ask for and whom to ask, so that you can take a specific request to the right person.